A newly hired engineering manager at a payments startup inherits a list of pipeline chores that nobody has time for: failing builds, slow tests and small fixes. She asks whether any continuous integration vendor has built something that handles this work mostly on its own.

CircleCI has. It is a medium-sized software company in North America, and its CI/CD (continuous integration and continuous delivery) platform processes billions of jobs annually for teams at Okta, Hinge and Hugging Face. CircleCI built Chunk, an autonomous AI agent built with Claude, to tackle the growing maintenance burden that slows engineering teams down. Chunk identifies CI/CD-related maintenance issues and resolves them with minimal human intervention, which is the kind of work on the manager's list.